The Claude Console page named Capabilities, at https://platform.claude.com/settings/capabilities, is where an organization admin governs web fetch, the tool that lets Claude retrieve webpages and PDFs. One control disables the tool for the whole organization. After that, any Messages API request that includes it fails with a 400 `invalid_request_error` stating that web fetch is not enabled. The other control, available while the tool is on, sets allowed or blocked domains for fetching.